**Claude Tag: Claude as part of a Slack team**

Claude Tag is the Anthropic product that brings Claude into a team's Slack workspace. The name describes the basic action: a team member tags Claude in Slack, and that tag is how work gets handed over.

The product is aimed at a particular kind of work, namely work that belongs to the team. Three ideas define how it is meant to be used. People tag Claude in Slack, they delegate in the open, and they keep everyone in the loop. A request made this way is something colleagues can follow, which suits a job that several people have a stake in.

Handing over a task does not end the person's involvement. After Claude Tag has been given work in Slack, users can steer it and correct it. Delegation with Claude Tag therefore has two parts that a user learns together: choosing what to hand over, and guiding the work once it has been handed over.

Claude Academy teaches both parts in a course called "Introduction to Claude Tag." It has 11 lessons and 1 quiz and runs 2.5 hours. The course covers three subjects:

- where to hand Claude Tag work
- how to steer and correct it
- the habits that help a person and their team get more from it over time

Someone who wants a much shorter first look can take the 3-minute Claude Academy tutorial "Getting started with Claude Tag."